The `mid-conversation-system-clear-at-2026-08-21` header enables the beta turn-scoped system message, set with `clear_at: "next_user_message"`, which is how a harness sends a progress reminder to Claude Fable 5.2. Once sent, each reminder stays in `messages`, unchanged, on every later request. Deleting or rewording a past reminder is an edit to an earlier turn, and that edit invalidates the thinking blocks that come after it.